**Troubleshooting: an unrecognized `error_code` in a Claude Messages API tool result**

*Symptom.* An application checks tool result blocks before sending them to the Claude Messages API (`POST /v1/messages`). Its check rejects an `error_code` such as `file_not_found` or `output_file_too_large`, or it fails when it looks for `error_message`.

*Cause.* The check uses one list of codes and one set of fields for every tool. The error objects for code execution, bash, the text editor and tool search share four codes, but they are not identical. The shared codes are `invalid_tool_input`, `unavailable`, `too_many_requests` and `execution_time_exceeded`.

| Error object `type` | Codes beyond the shared four | `error_message` |
|---|---|---|
| `code_execution_tool_result_error` | none | not defined |
| `bash_code_execution_tool_result_error` | `output_file_too_large` | not defined |
| `text_editor_code_execution_tool_result_error` | `file_not_found` | optional |
| `tool_search_tool_result_error` | none | optional |

*Fix.* Select the allowed list by the error object's `type`. Bash errors have five possible codes, and so do text editor errors, but the fifth code differs between them. Code execution errors and tool search errors have exactly four. Treat `error_message` as an optional string or null, and expect it only on text editor and tool search errors.

*A related mistake.* A `tool_search_tool_result` block does not always contain an error. Alongside its `tool_use_id` and optional `cache_control`, its `content` is either the error object or a `tool_search_tool_search_result`, which has a `tool_references` array. Read `content.type` before looking for `error_code`.